When a click landed beyond the edge of the picture, a parks department's mapping agent nudged it to the nearest corner, where it hit a button nobody intended. The developer's clamping caused that.

A driver for the computer toolset, in beta in the Claude Python and TypeScript SDKs, should refuse input the desktop shouldn't honor and leave the value alone. A point moved into range clicks where Claude didn't choose. Raise `ToolError` (throw it in TypeScript):

```python
from anthropic.tools import ToolError


def check_point(coordinate: list[int]) -> None:
    x, y = coordinate
    width, height = 1280, 720  # the size of this driver's screenshots
    if not (0 <= x < width and 0 <= y < height):
        raise ToolError(f"[{x}, {y}] is outside the {width}x{height} screenshot")
```

The same treatment fits a `wait` of several minutes and a very large `repeat` or `scroll_amount`. The SDK leaves this refusal to the driver.